**Q: I'm new to the LlamaParse plugin and want Claude to search across a set of documents. What index-related tools does it come with?**

The LlamaParse plugin for Claude has eight tools that concern indexes, which are what LlamaParse builds so that documents can be searched together. Four have names about creating and looking after indexes: `createIndex`, `syncIndex`, `getIndexStatus`, and `listIndexes`.

The other four have names about looking inside an index: `findFilesInIndex`, `grepFileFromIndex`, `readFileFromIndex`, and `retrieveFromIndex`. These names parallel the four filesystem-style search actions in the plugin's marketplace listing, which are locating relevant files, grepping for pattern matches, reading a file in full, and running hybrid retrieval.